A support team lead at a payments company already has simple questions handled. What wears his agents down are the tangled cases that bounce to senior staff and sit there.

Assembled's Assist platform, powered by Claude, targets that harder work. It focuses on resolving complex Tier 2+ issues, the cases beyond first-line support, rather than just deflecting simple queries. Anthropic's guide "Building effective AI agents" files it under AI-enhanced human support coordination.

The guide reports several results for Assist: a 20% increase in customer satisfaction while support spend went down, a reduction in escalations of over 50%, and an improvement of more than 30% in cases solved per hour. The escalation figure speaks most directly to the team lead's problem, and the cases-per-hour figure shows the reported effect on throughput.